**Should my parser reject unknown values in Security posture activities?**

*I normally validate strictly: closed enums, fail on extra keys. I planned to do the same for Security posture events from the Compliance API Activity Feed and drop anything with an unfamiliar `action`. Sound right?*

No, be tolerant here. For activities such as `org_security_control_attestation_updated`, which records attestation changes on the Security posture page, follow three rules. First, when `control`, `action`, or any other field holds a value that isn't documented, pass it through instead of rejecting or dropping the event. Second, ignore fields you did not expect. Third, handle a missing key and a `null` value the same way. For example, an activity with no `review_date` key and one with `"review_date": null` should take the same code path. A closed enum with no fallback breaks the first rule.